A consulting firm tags draft reports in Microsoft Purview and wants to stop tagged drafts from being uploaded to Claude. Its developer expected to parse each document herself, yet no bytes arrive.

File checks, a beta part of Inference hooks (Claude Enterprise only), send her AI security server a file frame to allow or deny each covered upload when **Check files** is on. Its `file` object always includes `sensitivity_labels`, what Anthropic found when it looked for labels, and `content`, the file itself or why it isn't sent. With **Send file content** off, those two fields can look like this:

```json
{
  "sensitivity_labels": {
    "type": "found",
    "labels": [
      {
        "type": "mip",
        "label_id": "33333333-3333-3333-3333-333333333333",
        "entra_tenant_id": "44444444-4444-4444-4444-444444444444"
      }
    ]
  },
  "content": {
    "type": "not_sent",
    "reason": "not_enabled"
  }
}
```

A `mip` label is a Microsoft Purview Information Protection label. She can match its `label_id` without receiving the document.